**Q: GitHub connection expired over the weekend. Is my Claude Code scheduled task dead?**

That depends on how long it stays disconnected. When a run of a Claude Code cloud scheduled task (formerly a routine, in research preview) comes due and your GitHub connection is missing or expired, the task skips runs until you reconnect, for up to 72 hours. Reconnect inside that window and the task resumes on its own, with nothing else to do.

After 72 hours without a connection, the task turns off. Reconnecting alone won't restart it at that point: reconnect GitHub first, then turn the task back on yourself. The on/off switch is at the top of the task's detail page.